**What information will our reviewers find inside a Safety Case?**

A Safety Case in Anthropic's Enterprise Frontier Safeguards (beta) carries identifiers and details. Those details include the status, timestamps, policy categories, any enforcement action taken, and references to the related Transcripts.

The conversation itself isn't in there. Safety Cases are part of Safety Correspondence, along with Safety Notices and your Safety Case Responses, and none of these ever contain prompts or responses. That text lives in Transcripts, the copies of prompts and responses that Anthropic writes in a form your team can read.